**I'm new to memory stores and the URL for getting a memory has two placeholders. What goes in each one?**

The Claude API's beta Retrieve a Memory endpoint has two path parameters, and both are strings. The first, `memory_store_id`, identifies the memory store that holds the memory, and its value begins with `memstore_`. The second, `memory_id`, identifies the memory you want back, and its value begins with `mem_`. They go into the URL in that order:

```
GET /v1/memory_stores/{memory_store_id}/memories/{memory_id}
```

The prefixes help you check your request: a `memstore_...` value belongs after `/memory_stores/`, and a `mem_...` value belongs after `/memories/`.